# A letter to a colleague who likes prefills

Dear Tomasz,

You asked why your recipe assistant broke when you pointed it at `claude-haiku-5-5`. Your Messages API requests close with an assistant turn for the model to carry on from, which is called a prefill. Claude Haiku 4.5 allowed this whenever thinking was off. Claude Haiku 5.5 returns a 400 for it, and disabling thinking changes nothing. The final item in `messages` needs to be a user turn.

I found four prefills in your code, and each has its own replacement.

The one that opens a JSON object exists to fix the format, so use structured outputs. The one that nudges the model to label a dish as starter, main or dessert is classification, and a tool with an enum field does that job. The one that stops the model from saying "Sure, here's a recipe" becomes a system prompt line asking for a direct answer. The reminder about the user's pantry contents belongs in the user turn.

Your retry logic for cut-off replies has the same problem. Quote the partial reply in a user message instead:

```text
Your previous response was interrupted and ended with `[previous_response]`. Continue from where you left off.
```

While you're in that file, delete `temperature`, `top_p` and `top_k`. Requests to Claude Haiku 5.5 should go without them, and prompting guides the behavior instead. If you set `temperature` hoping for more adventurous dishes, write that wish into the prompt.

Best,
Irene